**Screen reader and keyboard support in the Claude for Government Admin Console**

The Admin Console is where administrators manage Claude for Government. Three consecutive releases, 2026.08.25.2, 2026.08.26.1 and 2026.08.28.1, improved it for people who use a screen reader or a keyboard, and each addressed a different problem.

The first dealt with charts. Release 2026.08.25.2 gave the charts on the Analytics page text alternatives. A screen reader announces each chart by name and can read the plotted values as a table.

The second dealt with telling things apart and knowing where you are. With release 2026.08.26.1, dialog options, repeated buttons and usage meters were given distinct names for announcement, and every page received its own browser title. The setup wizards also began to manage keyboard focus, the point on the page that receives key presses. When the step changes, focus moves to the heading of the new step.

The third dealt with what happens after an action. Release 2026.08.28.1 made actions such as revoking a key or saving seats announce their result. It also made keyboard focus return to the control the administrator had used, where previously it was lost. The same release covered sign-in: the page opened by an emailed sign-in link began announcing its result to screen readers.

The two focus rules apply to different situations. Changing steps in a setup wizard sends focus to the new step's heading, while completing an action sends it back to the control that was used.